Daniel, an administrator at a university system, notices an unfamiliar name among the people proposed to administer the parent organization under Centralized Management. He wants to know which account was put forward and for what role.

The Claude Compliance API shows this in `parent_organization_centralized_management_setup_updated` activities, returned by `GET /v1/compliance/activities`. Two optional fields describe the proposed administrator. `nominee_account_id`, for example "user_01HX...", identifies the person added to or removed from the proposed administrators, or whose role changed. It applies to the actions `nominee_added`, `nominee_removed` and `nominee_role_changed`. `nominee_role` gives the role the person is proposed for (`admin`, `owner` or `unspecified`) and applies to `nominee_added` and `nominee_role_changed`.

An excerpt of such an event looks like this:

```json
{
  "type": "parent_organization_centralized_management_setup_updated",
  "action": "nominee_added",
  "nominee_account_id": "user_01HX...",
  "nominee_role": "owner"
}
```

On a `nominee_removed` event, Daniel reads the account from `nominee_account_id`.